**Preparing a notebook to generate embeddings**

Before a Python notebook can turn document chunks into text embeddings for semantic search, it needs a library from an embedding provider, because Anthropic doesn't currently generate embeddings. For a retrieval-augmented generation project on the Claude API that follows the recommended provider, running this in a cell takes care of the installation:

```bash
%pip install voyageai
```

The package installed is the VoyageAI library, which the code then imports as `voyageai`.